Anthropic's case study on Bolt, StackBlitz's vibe coding tool, says most companies do not keep their design system in one place. Typography lives in a Google Doc, components are scattered across Figma files, Storybook instances and GitHub repositories, and spacing and layout guidelines might be in a wiki or only in an engineer's head. The study calls this gap a major barrier to enterprise adoption of AI development tools. Without the company's actual design language, prototypes look generic and end up as throwaways that an engineer rewrites entirely before shipping.